"Cowork and plugins for finance" is an Anthropic announcement of Cowork updates aimed at financial services. It covered four things: Claude working across Excel and PowerPoint, five new finance plugins built by Anthropic, new MCP connectors for FactSet and MSCI, and partner-created plugins from LSEG and S&P Global. A plugin brings the domain expertise and workflow patterns of a particular function, while the two MCP connectors give Claude direct access to institutional data platforms.